**I'm designing our "connect your Claude account" screen for Linked billing. Can any employee at the customer approve, and what should the screen say?**

Approval has to come from someone with the Admin or Billing role in the customer's Claude organization, and your product should state that before real customers link. Linked billing, in beta for Claude Platform OAuth apps, connects that organization to a user profile of yours so Claude API requests can be billed to it. Two accounts are involved, so make both clear. Beside the link button, display which account in your product is being linked. Also ask the person to look at the Claude account shown on the approval page and check that it's the right one.